Candidates for gating come from the difference between what is "reachable by default" and what is "used by default." To find that difference, Claude reads to determine what a default install really uses and separately catalogs the entry points, meaning network listeners along with their pre-auth message handlers, entry files, exposed endpoints and bundled tools. Both inventories are required by the baseline step of the Claude Security plugin's Default Attack Surface Reduction stage.